Six stored values record how a business owner wants output delivered by Anthropic's Small Business plugin: `visual artifacts` (the default choice), `docx` for Word docs, `md` for markdown, `notion` for Notion pages, `canva` for Canva Docs, and `best for skill`. One of them is saved verbatim after the owner answers a multiple-choice question. That question is Step 4 of the `brand-style` skill, run as the seventh and last interview question in the `smb-onboard` checklist.